**I figured a major release would rename the install extras and drop the old Pydantic. We install `anthropic[bedrock]` and are still on Pydantic v1, so do I have two more migrations ahead of me?**

Neither migration is needed. In the `anthropic` Python SDK 1.x, the extras (the optional dependency groups named in square brackets) are called what they were called in 0.x: `anthropic[bedrock]`, `anthropic[vertex]` and `anthropic[aiohttp]`. Keep the extra and change only the version specifier, for example:

```text
anthropic[bedrock]>=1,<2
```

Pydantic v1 and Pydantic v2 are both still supported by 1.x, so your Pydantic version can stay where it is. The environment change to check first is the interpreter, because 1.x requires Python 3.10 or newer.